A quilting-pattern marketplace, written in Ruby, shows more AI workers in its admin view than the developer expected. She has been guessing from their names which ones came from the bulk pattern-conversion job.

In Claude Managed Agents (beta), these workers are session threads, and they have two origins. Each agent in a multiagent session works in a thread of its own, and a workflow run also creates threads. The field `workflow_run_id` separates the two groups: it has a value only on a run's threads.

On every other thread it is empty, written `nil` in Ruby, `null` in the API, `None` in Python and Rust, `Optional.empty()` in Java, and `""` in Go. The field is named `workflowRunId` in Java, `workflowRunID` in PHP, and `WorkflowRunID` in C# and Go. Her admin view can group threads with a `nil` check and drop the name guessing.